**Am I right that a project MCP server approval has to use the server's name exactly as it is spelled?**

You are, from Claude Code 2.1.323 on. That release changed approvals for project MCP servers, the ones defined in `.mcp.json`, so that they match on the server's exact name. An approval entry written in another spelling no longer counts as a match, and Claude Code asks again. If a project server you had already approved begins prompting after the update, compare the spelling in the approval entry with the server's name in `.mcp.json`.